Helen edits technical documents, and a colleague has handed her a draft plugin skill. Its summary begins "I help you with configs," and its instructions say "You should parse the config file." She wants to know which voice is expected in each part.

The writing style rules in the create-cowork-plugin component schemas, part of Anthropic's anthropics/knowledge-work-plugins repository, set a different voice for each part of a `SKILL.md` file. The `description` in the YAML frontmatter is written in the third person, as in "This skill should be used when...", and it lists specific trigger phrases in quotes. The body below the frontmatter uses imperative or infinitive form: "Parse the config file," not "You should parse the config file".

Helen therefore rewrites the summary to open with "This skill should be used when the user asks to" followed by quoted phrases, and she removes "You should" from every instruction in the body.